At a real estate agency, a backend developer and a browser developer are splitting the job of showing Zoom home-viewing meetings on listing pages. They need to agree on what the page sends to the server before joining, what comes back, and what happens on failure.

The Zoom plugin's "Custom Meeting UI (Web)" guide, in anthropics/knowledge-work-plugins, shows one such contract in its example:

```javascript
const res = await fetch('/api/signature', {
  method: 'POST',
  headers: { 'Content-Type': 'application/json' },
  body: JSON.stringify({ meetingNumber, role: 0 }),
});

if (!res.ok) {
  throw new Error(`signature_fetch_failed:${res.status}`);
}

const { signature, sdkKey } = await res.json();
```

The browser POSTs JSON holding `meetingNumber` and `role: 0` to `/api/signature`. A response that is not OK raises an error containing the HTTP status. Otherwise the page reads `signature` and `sdkKey`, both of which `client.join` needs.